**Q: There's a login on my Claude account from a place I've never been, on a device I don't own. What should I do?**

Terminate that session right away, and consider changing your password. That advice applies whenever you notice a Claude session from a location you don't recognize or a device you don't use, since an unfamiliar session might indicate unauthorized access.

To end it, go to Settings > Account and find the entry in Active sessions ("Where you're logged in" in the updated Settings layout). Click the three-dot menu (⋮) beside it, select "Log out," and confirm in the modal. The device will then need to log in again to access your account, except in Claude Code, which this action doesn't log out.